**Q: Layout tips for the relationship lists and talking points on the S&P Global sales tear sheet?**

The Sales/BD template of the S&P Global plugin's tear-sheet skill addresses both. For Key Relationships it suggests considering a two-column layout, with Customers and Vendors on the left and Partners and Competitors on the right. That arrangement saves vertical space while keeping each entry's descriptor visible. For Conversation Starters, the suggested questions a rep can bring to the meeting, it calls for the indented block-style bullets. The template regards the starters as the payoff of the document, so they should stand out visually.